Charges for `claude-opus-5-6` still showed up for a sheet-music transcription service after its developer pushed what he believed was a single-model setup. His Claude Managed Agents (beta) agent has the `multiagent_20261001` type, and it had been given an advisor, a model that the primary thread consults mid-turn. His update sent a `multiagent` block with no `advisor` member at all.

Silence about the advisor means "keep it." An update that leaves `advisor` out preserves the existing one, so consultations went on and were billed at the advisor model's rates. Removal takes an explicit value in the update:

```json
{"multiagent": {"type": "multiagent_20261001", "advisor": {"type": "disabled"}}}
```

This form is only for agents that already have the `multiagent_20261001` type. On a `coordinator`-type agent it would replace the whole block, drop the `agents` list, and leave `subagents` and `workflows` on by default.